A user-defined client tool in the Claude API is an object in the `tools` parameter with three fields: `name`, `description`, and `input_schema`. The schema lists the arguments that Claude supplies when calling the tool, and the developer's application runs the call. This Python definition has one required string argument, `location`:

```python
tools = [
    {
        "name": "get_weather",
        "description": "Get the current weather for a given location.",
        "input_schema": {
            "type": "object",
            "properties": {
                "location": {
                    "type": "string",
                    "description": "City and state, e.g. San Francisco, CA",
                }
            },
            "required": ["location"],
        },
    }
]
```